**`can_use_tool` before Python SDK 0.2.140**

`can_use_tool`, the approval callback set on `ClaudeAgentOptions` in the Python Claude Agent SDK, needs a companion on SDK versions before 0.2.140. On those versions the application must also register a `PreToolUse` hook, whose purpose here is to keep the input stream open for the callback. The hook returns this value:

```python
{"continue_": True}
```

The key is spelled `continue_`, with a trailing underscore.